Before Claude can read invoices, expenses or bank accounts from Zoho Books during a month-end close, it needs one identifier that each connector call requires. The month-end-prep skill in Anthropic's Small Business plugin has Claude look this value up once rather than before every read. Either `list_organizations` or `get_organization` provides it, and the second tool brings back the locale fields as well. The identifier is `organization_id`, and it is carried forward through the rest of the calls.